**Return value of Pause Deployment**

Pause Deployment, the Claude API endpoint at `POST /v1/deployments/{deployment_id}/pause` in the Managed Agents beta, answers with a 200 response whose body is a `BetaManagedAgentsDeployment` object. That object is the deployment itself, meaning the configured agent instance that binds an agent to its environment, credentials, initial events and optional schedule.